**A missing or blank flag value on the self-hosted runner**

A value made only of spaces continued to be read as `0`, and a flag left at the end of the arguments with no value continued to be ignored. What the November 4, 2026 release of Claude Code, 2.1.318, added was a warning at startup of the self-hosted runner for each of those two situations. The flag that this warning concerns is `--release-idle-session-min`.